The Protocol Foundation subskill of the clinical-trial-protocol skill, in Anthropic's anthropics/healthcare GitHub repository, covers only Sections 1-6 of a clinical study protocol. According to its notes, this focus keeps the output, about 1,500 lines, well within token limits. The result serves as the protocol's structural framework, and later phases append intervention details and operational content to it to complete the document.